**I run a small private pay agency and keep hearing about cost savings. Has anybody actually brought in more money after adopting Zingage?**

One reported case says so. Anthropic's case study on Zingage, the Claude-powered agent platform for home care, describes a private pay agency, a Senior Helpers franchise, whose biweekly revenue rose 35% within six months of deployment, from $96K to $130K. The case study attributes the growth to response speed. Every client inquiry got an immediate response, including those that came in after hours, and that captured business which previously went to voicemail or to a competitor. The result belongs to that one franchise.